A Go developer who wants to upload and manage files for Claude no longer has to opt in to a beta. With version 1.65.0 or newer of the Anthropic Go SDK installed, file operations work without any beta header, because the Claude Files API is out of beta. The service to call for those operations is `client.Files`.